**Our Linked billing app isn't live yet. I'm an Admin in the test organization, so why would I need to be on some list?**

The role and the list are separate requirements, and testing Linked billing (beta on the Claude API) calls for both. The person who approves on behalf of the test customer, your second Claude organization, must hold the Admin or Billing role there. Your Admin role satisfies that part.

The second requirement comes from the OAuth app's status: until the app is live, only people on its **Test users** list can link it. Add your Claude email address to that list. If a colleague with the Billing role in the test organization will approve in your place, add that colleague's Claude email address.